**Does tapping "Upgrade" in the Claude iOS app subscribe me to Pro?**

*I tapped "Upgrade" on the "Get more Claude" card, so I assume I'm on Pro now. Anything else to do?*

You aren't subscribed yet, because "Upgrade" only begins the process. In the Claude app for iOS, the next step after tapping "Upgrade" on the "Get more Claude" card in Settings is to tap "Get Pro plan." That button is how you choose the Claude Pro plan. Once you have tapped it, follow the payment instructions to complete the in-app purchase. From Settings, the order is "Upgrade," then "Get Pro plan," then payment.